A freelance developer named Tomás is starting a yoga studio's booking site and wants to add Zoom video classes to its React app. He is unsure which packages to install and what he needs beforehand.

The React Hooks reference in the Zoom plugin, a partner-built Claude plugin in Anthropic's knowledge-work-plugins repository, gives two commands. The first installs the Zoom Video SDK, and the second installs the React wrapper `@zoom/videosdk-react` from a tarball attached to a GitHub release:

```bash
npm install @zoom/videosdk
npm install https://github.com/zoom/videosdk-react/releases/download/v0.0.1/zoom-videosdk-react-0.0.1.tgz
```

Two prerequisites are listed: React 18+ and a Zoom Video SDK account with credentials. Tomás should check his project's React version first, and upgrade if it is below 18, then make sure he has the Video SDK account and credentials before running any session code.